Rashid coaches a youth football team. He logged in to the league's scheduling site during a Claude chat so that Claude could read the fixtures, and he expected that one login to cover one lookup and nothing more.

The login carries on after he steps away. Rashid signed in through Claude's cloud browser, a browser on Anthropic's servers that is in beta and rolling out gradually on Pro, Max, and Ultra plans. After a user signs in to a site there, Claude stays signed in to that site in that chat or task and can act as the user. That suits Rashid while he wants Claude working under his account. To end it, he takes control and signs out before handing back, both from the league site and from any account he used to sign in to it, such as Google or Apple.